**What gets logged when a user changes who an artifact is shared with, and what's in the record?**

The Compliance API activity feed (`GET /v1/compliance/activities`) records a `claude_artifact_sharing_updated` activity, which means that an artifact's sharing settings were updated. It identifies the artifact with `claude_artifact_id` and the artifact version with `claude_artifact_version_id`, both strings. The `audience` array describes the artifact's own sharing audience as it stands after the change, with entries of type `organization`, `users` or `anyone_with_link`. The `actor` object is included too, as on the other artifact activities. Keep in mind that `audience` covers only the artifact's own sharing; access can also come from a folder that contains the artifact.